**Parsing a JSON command received on the Zoom Video SDK command channel**

A JSON command arrives as a wide string, so the partner-built Zoom plugin's Windows Video SDK example first converts it to a `std::string` and wraps it in a `std::istringstream`. Parsing uses a `Json::CharReaderBuilder`:

```cpp
std::string narrowStr(cmd.begin(), cmd.end());

Json::Value root;
Json::CharReaderBuilder builder;
std::istringstream stream(narrowStr);

if (Json::parseFromStream(builder, stream, &root, nullptr)) {
    std::string type = root["type"].asString();
    Json::Value data = root["data"];
}
```

If the parse succeeds, the code branches on the type and pulls values from the data object; a sample "position" message yields `data["x"].asInt()` and `data["y"].asInt()`. All of this logic lives in `HandleJsonCommand(const std::wstring& cmd)`.